**Is there an expiry timer on conversation history in Claude Managed Agents? I can't find a setting and wondered if old runs just age out.**

They don't age out. In Claude Managed Agents (beta, header `managed-agents-2026-04-01`), a session is a stateful resource, and its transcript stays in place until you delete it. Removal is an action you take as the developer, not something the platform does for you in the background. If you want old transcripts gone, make deletion a step in your own workflow. Separately, be aware that Managed Agents is not eligible for zero data retention (ZDR), except for self-hosted Managed Agents under Legacy ZDR.